The `merchant-agent/managed-agents` directory of the anthropics/commerce-agents GitHub repository runs the merchant agent, which a business's staff use to run the back office, as an Anthropic-hosted agent on the Managed Agents API. That API is in beta. The work is divided between two parties on this path. The platform runs the agent loop and holds the session. The repository supplies what defines the agent's behavior: its skills, its prompt and its tool contracts.